Because customization options in the Zoom Meeting SDK for Web depend on which view an app uses, a question about changing the UI should begin by establishing that view. Code that relies on `ZoomMtg.*` points to Client View, delivered by CDN, whereas a call to `ZoomMtgEmbedded.createClient()` points to Component View, delivered through npm. This first step is set out in "Web Component View: UI Customization and Limitations", a reference in the partner-built Zoom plugin for Claude in the anthropics/knowledge-work-plugins repository.